Before a Friday rollout, a platform engineer at a game studio wants to check which add-ons one Claude Tag setup carries, and then change them from the same Python script. The fit is the beta `plugins` sub-resource of a Claude Tag bundle in the Anthropic Python SDK. A bundle is the organization resource that a `bundle_id` names. `retrieve` reads its plugins with GET /v1/organizations/claude_tag/bundles/{bundle_id}/plugins, and `update` changes them with a POST to that same path. Each call returns a `BetaClaudeTagBundlePlugins` object, so code that handles the read result can handle the write result too. Here `client` is the SDK client and `params` holds the request parameters:

```python
plugins = client.beta.organization.claude_tag.bundles.plugins
current = plugins.retrieve(bundle_id)
updated = plugins.update(bundle_id, **params)
```